**Staffing the review work in an EFS rollout**

A rollout plan for Enterprise Frontier Safeguards (EFS), which is in beta on Claude Platform, needs a line for reviewer names. Anthropic may send Safety Cases, and the duty to review them sits with the customer, so pick the people on your team who will handle them. The duty moves to you because of a feature that EFS never leaves on, Anthropic Human Review. Saving the workspace's EFS selection in the Claude Console disables it for that workspace.